**Q: A colleague told me one Zendesk customer got duplicate merging to 99% accuracy with Claude-powered agents. Did that happen?**

Yes, according to Anthropic's Zendesk case study, with the condition that the figure comes from a pilot. The customer handles more than 14 million service requests a year, and Zendesk helped it automate duplicate merging at 99% accuracy in its pilot. It did so with Zendesk's custom agents, which are AI agents that Zendesk customers create themselves for the business-specific parts of their service work and that run on Claude. The 99% figure belongs to that one customer's pilot.